**Swift LSP: SourceKit-LSP inside Claude Code**

Swift LSP is a plugin for Claude Code, listed in the Claude plugin marketplace. It integrates SourceKit-LSP, Apple's language server for Swift, with Claude Code in order to provide code intelligence for Swift projects. The language server is the component that supplies that intelligence, and the plugin is what connects the server to Claude Code.

In this plugin, "code intelligence" means a group of features for .swift files. The marketplace listing names four as examples: code completion, jump-to-definition, find references and real-time diagnostics. Code completion suggests how to finish code that is being written. Jump-to-definition leads from a name to the place where it is defined, and find references goes the other way, from a name to the places where it is used. Real-time diagnostics report problems in the code as work proceeds.

The plugin's scope is described in two ways. In terms of project type, it works with Swift Package Manager projects. In terms of language, it provides cross-language support for Swift and C-based languages, so its reach extends beyond Swift alone.

SourceKit-LSP itself is not a separate download. The server comes bundled with the Swift toolchain, which means that a system with Swift installed already has it. Beyond that Swift installation, no separate installation of the language server is required.